Not every command that runs outside Claude Code's Bash sandbox waits for approval. A command you excluded from the sandbox can go ahead unprompted if it is read-only, or if it is a filesystem command like `mkdir` or `touch` and the permission mode is `acceptEdits`. Excluded commands, and commands Claude retries unsandboxed, can also bypass the approval step when they match one of your allow rules, for instance `Bash(curl *)`.